**Q: My Claude agent calls the same lookup tool dozens of times per task, and each call means another trip through the model. Can I cut those trips down?**

Look at programmatic tool calling on Claude Platform. It lets Claude call your tools from code that runs in the code execution container. The usual pattern spends one model round trip on every tool call, and programmatic tool calling replaces that by having the code make the calls. In a task like yours, Claude could write code that goes through the list of items and invokes your lookup tool for each one from within the container. The tools are still yours. What changes is that the calls come from code, without a separate model turn for each.